Appendix A and Appendix B close the memo drafted by the internal-investigation skill, in the employment-legal plugin of Anthropic's claude-for-legal repository. Appendix A, the Chronology of Events, is auto-generated from investigation log entries sorted by `date_of_event` (when the event occurred) and not by `date_logged`. Its format is:

```
Date | Summary | Source (Entry ID)
```

Appendix B, Documents Reviewed, is a summary table drawn from `documents-reviewed.yaml`.